**An invalid MCP tool that still reaches Claude**

Claude Code normally excludes a Model Context Protocol (MCP) tool whose input schema is invalid, but there is an exception. While feature flag fetching is enabled and the flags have yet to arrive, the tool passes to Claude exactly as the server declared it. Versions earlier than v2.1.328 also left such tools in place with fetching turned off. You can recognize the pending-flags case in the server's log, which records this text for the tool: `input schema would be rejected by the Anthropic API`.